Ten seats at $25 each add up to $250, payable on the day the billing cycle opens, which is January 1 in Anthropic's illustration. The figure is for US customers, comes before any tax, and may change at Anthropic's discretion. It shows the start-of-cycle charge for 10 Standard seats on a Claude Team plan with monthly billing.